An agency opens a fresh Anthropic workspace for each new project, and Noor, who maintains its automation, is tired of extending the same access rule every time.

One setting on `anthropic_federation_rule`, the resource in the public beta Anthropic Terraform provider that binds an external OIDC identity to Anthropic, covers her case:

```terraform
applies_to_all_workspaces = true
```

This enables the rule for every workspace in the organization, including workspaces created later. The target service account must still be a member of the workspace a token is scoped to.

Noor should read the rule's read-only `workspace_ids` attribute with care. It lists the tagged IDs of enabled workspaces, but it is ignored at exchange time when `applies_to_all_workspaces` is true, and it may still be non-empty. The list may also be empty for older rules that only carry the legacy `workspace_id` binding.